A developer working with the Zoom Video SDK on Linux may need video frames in order to record or transcode them, run computer vision on them, or stream them to a third party. Raw video capture is the approach recommended for those three cases by the Zoom plugin for Claude, which is kept in the partner-built section of the anthropics/knowledge-work-plugins repository on GitHub. The plugin's Video SDK skill for Linux gives this guidance in an example titled "Raw Video Capture (Linux)", and advises using the pattern "when you need a minimal starting point for frame capture and downstream processing."